When a Go program needs to look at an organization's connector requests, it can page through them at GET /v1/organizations/connector_requests or fetch a single one at GET /v1/organizations/connector_requests/{directory_connector_id}, where the directory connector ID identifies the request. Either way the data is typed as `anthropic.BetaConnectorRequest`. The Anthropic Go SDK names these beta calls `List` and `Get` on `client.Beta.Organization.ConnectorRequests`:

```go
client.Beta.Organization.ConnectorRequests.List(ctx context.Context, params anthropic.BetaOrganizationConnectorRequestListParams) (*pagination.PageCursor[anthropic.BetaConnectorRequest], error)
client.Beta.Organization.ConnectorRequests.Get(ctx context.Context, directoryConnectorID string, params anthropic.BetaOrganizationConnectorRequestGetParams) (*anthropic.BetaConnectorRequest, error)
```